# How Claude Desktop reaches an SSH host

An SSH remote session in Claude Desktop connects from the user's device to a host. Two different programs can make that connection. One is the OpenSSH client installed on the device. The other is an SSH client that ships inside Claude Desktop, called the built-in client, and the app also refers to it as the built-in library.

The default depends on the platform. On macOS and Linux, Claude Desktop uses the device's OpenSSH client. Authentication therefore relies on whatever Kerberos (GSSAPI), certificate, and `ssh_config` support the organization's own OpenSSH build provides. On Windows, the default client depends on the host.

Every device needs the OpenSSH client, meaning both `ssh` and `ssh-keygen`. For that client to make the connection, it must be OpenSSH 7.6 or later, and Windows devices need a newer version than 7.6.

Choosing the built-in client does not remove OpenSSH from the picture. When the `sshTransport` setting is `builtin`, Claude Desktop still runs the device's OpenSSH tools for three jobs: evaluating the user's SSH configuration, looking up host keys, and running the session's terminal.

A device can have more than one `ssh` installed, so the app needs a rule for picking one. Unless an administrator pins an installation with the `sshClientPath` setting, Claude Desktop runs the first `ssh` that it finds on the user's `PATH`. On macOS and Linux, it can also run the system program at `/usr/bin/ssh`.